**Q: Do I have to run Render's MCP server on my own machine? And how does it log in to my account?**

No local install is needed, because Render hosts its official MCP server itself. The address is https://mcp.render.com/mcp. This is the server behind the Render connector in the Claude marketplace, which lets AI apps and agents manage Render infrastructure through natural language. For authentication, it connects over OAuth, and a Render API key is the alternative.